**Q: Claude Code's `/ship` says `Couldn't reach` our GitLab remote. Is the server down?**

Not necessarily. On GitLab, Bitbucket, or Azure DevOps, `Couldn't reach` and `didn't answer, or it has no branches yet` can appear when, for example, the host redirects your remote's address. Test for that in your shell:

```
git ls-remote <remote>
```

If the output shows `warning: redirecting to` followed by an address, run `git remote set-url <remote>` with that address, then run `/ship` again.

With no redirect warning, follow any steps that the message lists, or push the branch yourself.